An auction site for vintage bicycles grew in layers: a PHP storefront, a Ruby admin panel and a Rust bid engine. All three will call Claude through AWS, and the lead assumed that adding the plain Anthropic SDK to each would finish the setup.

Each language's setup for Claude in Amazon Bedrock includes something more. PHP pairs the SDK with an AWS library in one Composer command:

```bash
composer require anthropic-ai/sdk aws/aws-sdk-php
```

Ruby also brings in an AWS library, through a second Bundler command:

```bash
bundle add anthropic
bundle add aws-sdk-core
```

Rust takes a different route. The `anthropic` crate is added with its `bedrock` feature flag turned on, and `tokio` is added with the `macros` and `rt-multi-thread` features:

```bash
cargo add anthropic --features bedrock
cargo add tokio --features macros,rt-multi-thread
```